Before embedding a Zoom meeting in a web app, a developer needs a backend auth endpoint that generates signatures and a modern browser: Chrome, Firefox, Safari or Edge. A Zoom app is also needed, with Meeting SDK credentials obtained from marketplace.zoom.us, the Zoom Marketplace, plus the SDK Key (Client ID) and Secret. JWT/signature generation is covered by a separate skill, zoom-oauth. These are the prerequisites that the partner-built Zoom plugin's `zoom-meeting-sdk-web` skill lists for the Zoom Meeting SDK for Web.